`AnthropicBeta` holds the beta-flag constants of the Claude API Java SDK, and its package is easy to confuse with a neighbor. It sits in `com.anthropic.models.beta`. The similarly named `com.anthropic.models.beta.messages` is a different package, the one with the beta request and response types such as `BetaMessage` and the beta `MessageCreateParams`. A file that needs both kinds of type imports from both places.

```java
import com.anthropic.models.beta.AnthropicBeta;
import com.anthropic.models.beta.messages.MessageCreateParams;
```